Before pushing a proxy change to her engineers, Noor has one worry: they run services on their own machines, and she doesn't want requests to `localhost` sent off to the proxy.

In Claude Desktop on 3P, version 1.44121.1 or later, proxy variables in the `env` block of Claude Code managed settings override the app's values for the agent (the Claude Code engine that runs sessions) one variable at a time.

* A managed `HTTPS_PROXY` replaces the app's proxy, and the app's loopback `NO_PROXY` entries stay in place.
* A managed `NO_PROXY` replaces the app's list. When the app is also supplying the proxy, it appends its loopback entries to the managed value.

If Noor sets only one of the two while the app supplies a proxy, loopback stays excluded. If she sets both, she can write the entries herself: `localhost,127.0.0.1,::1,.example.corp`.